**Valid `source` values for `$.settings.read`**

*Claude Code mods API: which names can I pass as `source`, and what does each map to?*

When a mod calls `$.settings.read({ source })`, the argument names exactly one settings source to read instead of the merged result. There are five choices:

* `user` reads `~/.claude/settings.json`.
* `project` reads `.claude/settings.json`.
* `local` reads `.claude/settings.local.json`.
* `flag` covers what was passed with `--settings`, plus the SDK's inline settings.
* `policy` covers managed settings.

For example, `$.settings.read({ source: 'local' })` resolves to the contents of the local source as one object. If the source you name has no settings, the call gives you `{}`.